The iOS simulator is integrated with Claude in some of Spotify's workflows, Niklas Gustavsson said when Boris Cherny asked how deep the verification in Spotify's Honk agent goes. Gustavsson, Spotify's Chief Architect and VP of Engineering, described cases where the pairing automates things like going directly from designs in Figma to UI implementations. Spotify has been using it, for example, to port its TV apps from its iOS apps, and he called it "a very effective way for us to work."